**Telling apart the 400 errors of a file metadata call**

The specific error codes of the Claude API's Get File Metadata endpoint (`GET /v1/files/{file_id}`), such as `cmek_key_disabled` and `organization_on_hold`, share HTTP status 400, so the status alone does not show which one occurred. A client identifies the code by parsing the response body and reading the value of the nested field `error.details.error_code`.